**Fields of a per-tool config in `agent_toolset_20260401`**

`BetaManagedAgentsWriteToolConfig`, `BetaManagedAgentsGlobToolConfig` and `BetaManagedAgentsGrepToolConfig` are three of the per-tool config objects in a Managed Agents `agent_toolset_20260401` toolset, as the Claude API's beta Create Agent endpoint (`POST /v1/agents`, beta header `managed-agents-2026-04-01`) returns them. Every per-tool config carries four fields: `type`, `name`, `enabled` and `permission_policy`. Both `type` and `name` equal the tool's name, `enabled` is a boolean, and `permission_policy` is the permission policy for executing the tool. This fragment of a `write` config omits `permission_policy`:

```json
{ "type": "write", "name": "write", "enabled": true }
```